**Q: Since the thinking text in my Claude Messages API responses is an empty string, I figure we aren't paying for any thinking. Right?**

A: That's a misreading. The `thinking` field inside a `thinking` block is empty when the request doesn't ask for a summary of the thinking. The thinking itself is still billed as output. One example response from `claude-opus-5-6` to a multiple-choice question had this content:

```json
[
  {"type": "thinking", "thinking": "", "signature": "EosnCkYICxIMMb3LzNrMu..."},
  {"type": "text", "text": "C"}
]
```

Its `usage` reported 31 `output_tokens`, although the visible answer was one letter. Go by `usage` rather than by the text you can see. If you want Claude to use fewer tokens, set a lower effort level.